Omar is building a Rust bot that shows his operations team the requests for a higher spending cap in their Anthropic organization. He tests against a mock server, and his stub never matches, because he registered it at a URL beginning with `/v1/organizations/spend_limits/`.

The method chain in the Anthropic Rust SDK is nested, but the URL is not. `client.organization().spend_limits().increase_requests()` reads spend limit increase requests from `spend_limit_increase_requests`, directly under `/v1/organizations`:

- `list(IncreaseRequestListParams)` calls `GET /v1/organizations/spend_limit_increase_requests` and returns `Page<SpendLimitIncreaseRequest>`.
- `retrieve(IncreaseRequestRetrieveParams)` calls `GET /v1/organizations/spend_limit_increase_requests/{spend_limit_increase_request_id}` and returns one `SpendLimitIncreaseRequest`.

Those are the types that awaiting each call produces. Omar moves his stub to the flat path and leaves the SDK calls unchanged.

```rust
// params: IncreaseRequestListParams
client.organization().spend_limits().increase_requests().list(params).await
```